pr-review-toolkit and code-review are the two official Claude Code plugins for review listed by the claude-automation-recommender skill. The first is meant for PR (pull request) review workflows and offers specialized review agents for code, tests and types. The second performs automated code review with multiple agents and confidence scoring. For a PR-based workflow, the skill recommends pr-review-toolkit.